**Is "keep the system prompt, tools and old messages identical" absolute when changing Claude models, or is there a carve-out?**

There is one exception: a target model that doesn't accept system messages. In every other switch, hold the system prompt, tools and earlier messages steady. On models with preserved thinking, such as Claude Sonnet 5.5 or Claude Fable 5.2, thinking blocks are tied to that content, and a request that fails the prefix check can get a 400 error from the Claude API. Plan for the exception even if you never pick such a model yourself. Any switch can land on one, including a switch made by a router, a fallback after a refusal or a server-side fallback.